**Can a Claude Code mod insist that an actual human approves a tool call, and can it tell whether the call only reads?**

Yes on both counts, starting with Claude Code 2.1.304. That release lets a mod include `decider: "person"` in its answer to the `tool.check` event. With that set, the ask can be approved only through the permission dialog or by a host's callback. Where nobody can be asked, the call is refused, and the refusal carries the reason the mod gave.

The same release also added `e.isReadOnly` to the `tool.check` event. It is set when the tool call is read-only, so a mod can tell those calls apart from the rest before it answers.